`MAX_MAIN_TURNS` and `MAX_SUBAGENT_TURNS` bound the loops in Anthropic's Python orchestration mode example for the Claude API, which fans tasks out to parallel subagents. The main loop gets 30 turns and subagents get 15. If the `DOC_TEST_MODE` environment variable is set, both fall to 1 and `MAX_TOTAL_SUBTASKS` falls to 2. That variable serves the automated docs harness, so leave it unset for real runs.

```python
DOC_TEST_MODE = bool(os.environ.get("DOC_TEST_MODE"))
MAX_TOTAL_SUBTASKS = 2 if DOC_TEST_MODE else 200
MAX_SUBAGENT_TURNS = 1 if DOC_TEST_MODE else 15
MAX_MAIN_TURNS = 1 if DOC_TEST_MODE else 30
```